Halfway through a refactor, a hobbyist game developer realizes she wants Claude Code to behave a little differently. She has never written an extension for it and doesn't want to abandon the session she is in to learn how.

She doesn't have to write it herself. Claude Code supports mods, small TypeScript functions that hook into its actions, such as calling a tool or drawing part of the screen, and run before, after, or instead of them. Anthropic says a user can ask Claude Code to write a mod, and Claude Code can then install it and hot reload it in that session, meaning the mod is loaded into the session already running. She describes the behavior she wants, asks Claude Code to write the mod, and lets it install and hot reload the result. Mods are not sandboxed, which is why Anthropic says to install them only from trusted sources.